A junior associate has drafted a complaint and is worried the other side will move to throw it out before any evidence is exchanged. He wants to know which allegations are exposed.

For a case at the pre-filing or pleadings phase, the `/claim-chart` skill in Anthropic's claude-for-legal repository (Litigation Counsel plugin) frames its civil element chart, a row-by-row list of what a claim must establish, around one question: does the complaint allege each element with plausibility? The skill points to *Ashcroft v. Iqbal*, 556 U.S. 662 (2009) and *Bell Atl. Corp. v. Twombly*, 550 U.S. 544 (2007) for that standard. It treats any element pleaded on information and belief without factual support as a 12(b)(6) target, meaning an opening for a motion to dismiss. He runs `/claim-chart --civil`, gives the cause of action and his side, and answers that the phase is pleadings.